**Q: We offer EFS to our customers, and one of my changes got rejected. I assumed the troubleshooting guide was only a list of error codes, so is it any use here?**

It's broader than that. The Troubleshooting guide for Enterprise Frontier Safeguards (EFS) for platforms, meaning companies that serve Claude to their own customers, covers three kinds of problem: refused changes, missing controls, and error codes. A rejected change falls under the first, so that guide is the right place to look. Go there as well when a control you expected is missing.

One rule is worth checking if you have linked an internal organization for your staff: after linking, only a person who is an admin of all the linked organizations can make changes in the Verification Portal. EFS is in beta.